A travel-technology wholesaler supplies a Claude-powered trip planner to booking companies. One booking company repackages the planner and sells it to independent tour operators, and it asks whether those operators inherit the arrangement under which safety data stays in the wholesaler's storage.

They don't. The arrangement is Enterprise Frontier Safeguards (EFS), in beta for customer traffic on select models, where encrypted prompts and responses go to a bucket held by the platform or its customer, and the bucket holder reviews what safety monitoring finds. A platform approved by Anthropic can offer EFS to its own customers, but the offer stops there. When those customers serve Claude to customers of their own, the downstream customers can't get EFS through the platform.

The wholesaler's developer should tell the booking company that the tour operators are not covered by the wholesaler's EFS offering, and should keep that promise out of reseller materials.